Replacing a response file, the JSON that answers a Safety Case in Enterprise Frontier Safeguards (beta), works only for a limited time. Anthropic counts the first valid response it reads, and from then on the answer can't be changed. Storage changes carry a separate risk. Before you change or remove a workspace's safety data bucket or its Case bucket, respond to that workspace's open Safety Cases and wait until they close. Otherwise Anthropic might not read the file you wrote.